A student building her first travel server wants client applications to show a friendly label, a short explanation and a form for her vacation planner. She has been cramming all of this into one long string.

The Model Context Protocol (MCP) gives each piece its own field in a prompt definition. Prompts are reusable, user-invoked templates, and `prompts/list` returns their definitions. A definition has a `name`, a `title`, a `description` and an `arguments` array. Each argument has a `name`, a `description` and, optionally, `required`.

```json
{
  "name": "plan-vacation",
  "title": "Plan a vacation",
  "description": "Guide through vacation planning process",
  "arguments": [
    { "name": "origin", "description": "City to depart from", "required": true },
    { "name": "budget", "description": "Total budget in USD", "required": false }
  ]
}
```

In this definition `origin` must be supplied and `budget` may be left out. Arguments carry no type, and every value is sent as a string.